The user profiles API on Claude Platform, at `/v1/user_profiles`, stores metadata about your end customers and contains no prompts or outputs. Profile data is retained according to Anthropic's standard policy until you delete the profile, and the API is not eligible for zero data retention (ZDR). It is also not a HIPAA-eligible service. HIPAA-enabled organizations can still use it, provided that the profile data they send includes no protected health information (PHI).